The setup notes for a school district's staff budgeting tool say to find a switch called "Turn on usage credits", but the developer's screen shows no such wording. The district pays for Claude Enterprise on a seat-based plan and wants to cap what each curriculum writer spends.

Capping members is done with the Spend Limits API, and seat-based Claude Enterprise plans must have usage credits turned on as a prerequisite (usage-based Enterprise plans need no such setup). The toggle lives in claude.ai Organization settings at https://claude.ai/admin-settings/usage, and it carries one of two labels: **Turn on usage credits** or **Enable extra usage**. A developer who sees the second label has found the right control.

If the toggle cannot be switched on, the people to ask are the primary owner, an organization owner, or the district's Anthropic account team. The steps are described at https://support.claude.com/en/articles/12005970.